Lena's newsroom tool measures how long Claude Opus 5.6 takes to stream an article summary. Her stopwatch stops whenever a piece of content finishes, so a reply with several pieces is logged as several short replies.

Two Claude API events mark the edges of the whole message. `message_start` fires once, at the beginning, and contains message metadata. `message_stop` also fires once, at the end, and signals that the message is complete. Her current trigger, `content_block_stop`, marks only the end of one content block, such as a text or tool_use block.

In the Python SDK, with `article` holding the story text:

```python
import time

with client.messages.stream(
    model="claude-opus-5-6",
    max_tokens=64000,
    messages=[{"role": "user", "content": f"Summarize: {article}"}]
) as stream:
    for event in stream:
        if event.type == "message_start":
            started = time.monotonic()
        elif event.type == "message_stop":
            print(f"{time.monotonic() - started:.1f}s")
```

Each completed reply now produces one measurement.